Tomás maintains an internal script that dozens of colleagues use to run Claude Code with `claude -p` on their branches. The requests are nearly the same from one person to the next, and he would like the cached prompt to be reused more across all of them.

A command-line flag addresses this. On April 9, 2026, Claude Code 2.1.98 added `--exclude-dynamic-system-prompt-sections` to print mode, the mode started with `claude -p`. Its stated purpose was improved cross-user prompt caching, which matches a setup in which many people send similar work. Tomás adds the flag to the shared script:

```bash
claude -p --exclude-dynamic-system-prompt-sections
```

The flag was added for print mode, so it belongs in scripted `claude -p` calls like his. Colleagues need version 2.1.98 or later, which `claude --version` reports.